Code for the Claude Platform that still refers to `skills-2025-10-02` has a documented way forward, because Anthropic publishes steps for migrating from it. Those steps are documented together with the usage of the API for working with skills. That interface is the Skills API, and its path on the Claude API is `/v1/skills`.